Anthropic's article "Turning conversation into knowledge: how Slack builds human-agent teams" offers two practices for delegating roles to agents. Routine, transactional tasks, such as filing a help desk ticket or pulling last week's metrics into a status update, should go to a general agent instead of asking people to remember a specialized tool. And if people can't articulate what an agent is for, it may be time to retire it.